The content-generation agent is one of five agents in the Brand Voice plugin, listed in the Claude marketplace. It generates brand-aligned sales and marketing content, and it does so by applying brand guidelines to specific content requests. Its description recommends using it for cases such as long-form content or batch generation.